A hobbyist's robot arm sorts toy bricks by reaching for the pixel position Claude reports. A shrunken photo would send the gripper to the wrong spot, and the builder wonders whether enabling the server-side fallback beta opens a gap.

It does not. In the Claude Messages API, an image block marked this way is never served to a model resized, in any mode of that beta:

```json
{
  "type": "image",
  "source": { "type": "base64", "media_type": "image/png", "data": "..." },
  "transformations": { "oversized_image": "error" }
}
```

The guarantee also covers files that the API cannot measure. A marked image with undeterminable dimensions is rejected, not passed through. That rejection uses different wording from the resize error: it reports that the image's source dimensions could not be determined. Error handling in the arm's software should expect both messages.